The Railway connector gives Claude several ways to inspect a user's Railway setup. Claude can list projects, services, and deployments, and it can check the live status of an environment. It can also pull three kinds of logs: build logs, deploy logs, and HTTP logs. The connector's Claude marketplace listing presents these abilities as help with debugging production issues without leaving the conversation.